A small script at a ferry company copies the winning prompt version of its Claude-powered timetable assistant into a release note. After an overnight tuning session, the note names the untouched starting version as the winner. The developer had treated rounds as numbered from one, with the original run first.

The eval hill-climbing loop for Claude apps (`/claude-api hillclimb`) records its best result in the state file `_state.json`, and `best.round` counts from zero. Round 0 is the baseline, the run made before any change. Consider this entry:

```json
{ "best": {"round": 1, "test_score": 0.70} }
```

It says that the first changed variant, stored in `v1/`, is the best so far, with a test score of 0.70. A value of 0 would mean the `baseline/` run is still the best. The script should map 0 to `baseline/` and 1 to `v1/`.